**I was told that Claude's Message Batches API can't use prompt caching and that batches can't be deleted. Still true?**

Neither claim holds. The Message Batches API, which processes large batches of messages asynchronously at half the standard Claude API cost, has had a delete endpoint since December 19, 2024.

It also supports prompt caching, the feature that caches and reuses prompt content to lower cost and latency. On January 10, 2025, Anthropic optimized prompt caching in the Message Batches API to improve the cache hit rate, that is, how often a request finds its content already cached. If the requests in your batch share a long set of instructions, caching is available to them.